`anthropic.ToolUnionParam` is the element type of the `Tools:` slice in an Anthropic Go SDK Messages request. The union has `Of*` fields, and you set the one that matches the kind of tool. A custom tool, defined as a `ToolParam`, goes in `OfTool` as a pointer. An Anthropic-defined tool goes in its own matching field, for example `OfBashTool20250124` for bash.

```go
// t is an anthropic.ToolParam
tools := []anthropic.ToolUnionParam{
    {OfTool: &t},
    {OfBashTool20250124: &anthropic.ToolBash20250124Param{}},
}
```